Pine Labs Payments Assistant, a plugin in the Claude marketplace that connects Claude to a Pine Labs merchant account, names three audiences in its listing. It is built for merchants, for finance and operations teams, and for developers who are integrating Pine Labs. The plugin answers plain-language questions about payments data and also gives help with integration work.